Hyun-woo, a site reliability engineer, is asked to approve a public endpoint that starts agent sessions. He wants to know which requests it accepts and how much work one request can trigger.

In the Cloudflare Worker demo in anthropics/claude-quickstarts, that endpoint is the Worker in `src/index.ts`. It accepts POST requests only and caps the body at 1 MiB. It then checks the webhook signature. After those steps it drains the self-hosted environment's work queue: it polls for a work item, acks it, and repeats until the queue is empty, handling 25 items at most. Any work item whose environment or ID shape is wrong gets skipped. The sessions themselves do not run in this file; each one runs in its own Durable Object, defined in `src/runner.ts`.